**Going straight to a rendered MCP App with one URL**

An automated driver can skip the clicks in the MCP Inspector web client and arrive at an MCP App (a tool with UI) already rendered. The link states which tool to open and may give arguments, which are layered on top of the defaults in the tool's schema. Triggering the call without a click requires the session token for the current launch, just as connecting through `autoConnect` does, because a real call is fired. The parameters are:

```
openApp=<toolName>
appArgs=<base64url(JSON)>
autoOpen=<token>
```